**Q: What if a client messages us that her scalp is burning after a bleach? Does the Beauty Salon CRM by MakeBox plugin have anything for that?**

Yes. The Beauty Salon CRM by MakeBox plugin for Claude includes a component named `client-had-a-reaction` for handling that kind of message. It applies when a client writes about burning, itching, swelling, a rash, blisters, sore eyes or trouble breathing after a salon service. The services it names are color, bleach, lash, nail and wax, and it extends to other salon services as well. A client reporting burning after a bleach therefore falls within what this component covers, as does someone describing sore eyes after a lash appointment.